Skills are folders of instructions, scripts, and resources that Claude loads dynamically for specialized tasks, and they are offered on two developer surfaces. Claude Code supports skills. The Claude API offers them as well, in beta, to all API users who use the code execution tool. The beta label and the code execution tool condition describe API access.